**Q: Zoom RTMS signature: what string do I sign, and with what key?**

Sign the client ID, the ID value and the stream ID, joined by commas in that order, using HMAC-SHA256 keyed with your client secret. The signature is the hex digest. The ID value is the `meeting_uuid` or `session_id` taken from the webhook that announced the stream.

The RTMS connection reference in the partner-built Zoom Plugin for Claude, in Anthropic's knowledge-work-plugins repository, shows it in Node.js:

```javascript
const crypto = require('crypto');

function generateSignature(clientId, idValue, streamId, clientSecret) {
  const message = `${clientId},${idValue},${streamId}`;
  return crypto.createHmac('sha256', clientSecret).update(message).digest('hex');
}
```

The client secret serves only as the key and does not appear in the signed message. Your app generates this signature before connecting to the signaling WebSocket.